`catalyst-calendar`, an equity-research skill in Anthropic's anthropics/financial-services repository, groups upcoming events, or catalysts, into four categories: earnings and financial events, corporate events, industry events and macro events. The earnings and financial category has five items. These are the quarterly earnings date and time (pre- or post-market), the annual shareholder meeting, the investor day or analyst day, the capital markets day, and debt maturity or refinancing dates.